One ton of CO₂ permanently removed from the atmosphere is what a single carbon removal credit stands for, in the form of a verified certificate. Companies buy such certificates when they want to offset their emissions. Stripe, JP Morgan and Google are among the buyers that rely on the credits sold by Charm Industrial, a carbon removal company that uses Claude.